**I answered the outstanding tool call on my budget-capped session, got no error, and then nothing happened. Did the agent lose my result?**

Your result was recorded. A Claude Managed Agents (beta) session at its budget accepts `user.tool_result` and `user.custom_tool_result` because they settle work that was already under way. What it won't do is issue a new model request in response, so the session remains paused at its cap.

In a session with async tools, you may see the status go to `running` after your result, with no model request, before the session goes idle with `budget_reached`.

To get the agent moving, change the budget to a value above the consumed list cost, or remove it permanently. Either update resumes the work that the budget paused.